**The `toolSpec` shape for Claude on Amazon Bedrock**

`toolSpec` is the top-level key of a tool schema for Claude on Amazon Bedrock. It holds the tool's `name`, its `description` and an `inputSchema`, whose `json` key contains the JSON schema of the tool's input. That JSON schema uses `"type": "object"`, a `properties` map giving a type and description for each field, and a `required` list. In Python:

```python
article_details_schema = {
    "toolSpec": {
        "name": "article_details",
        "description": "Extracts key information from an article",
        "inputSchema": {
            "json": {
                "type": "object",
                "properties": {
                    "title": {
                        "type": "string",
                        "description": "The title of the article"
                    }
                },
                "required": ["title"]
            }
        }
    }
}
```